**Plans that include Claude Code artifacts**

Claude Code artifacts, the interactive pages Claude Code publishes from a session to claude.ai, are available on Pro, Max, Ultra, Team, and Enterprise plans. On Pro, Max, and Ultra, an artifact is private to you until you share it, and no admin management applies. On Team and Enterprise, artifacts are on by default, and an Owner can turn them off for the organization in claude.ai admin settings. The plan is one of several conditions that must all be met.